The owner of a professional training business wants to serve far more learners without hiring in proportion, and asks whether anyone has reported growing volume while cutting costs. Section, an AI workforce transformation company that uses Claude, made such a statement in Anthropic's case study. COO Taylor Malmsheimer said the results were already showing in the business model: "We'll 8X the number of employees we upskill this year, yet we're spending less on delivery and administration costs than we did last year." The eightfold growth was a projection for the year of the case study, while the lower delivery and administration spending was described against the prior year.